PostToolUse, PreToolUse and Notification are the three Claude Code hook events used in the hooks-patterns reference of the claude-automation-recommender skill, from the claude-code-setup plugin. A hook is a command that runs automatically on an event. PostToolUse carries auto-formatting, linting, type checking and test runs after edits. PreToolUse carries the protective rules that block edits to sensitive files and lock files. Notification carries alerts, such as a sound when Claude asks for permission.